A support engineer keeps a Claude Code session open beside her ticket system, which she has connected through an MCP server. Every so often she types "anything new?" so that Claude calls the server again, and she would rather hear from the server when something happens.

Claude Code 2.1.349, released on December 16, 2026, added subscribing to events from MCP servers. MCP is the open standard through which Claude Code connects to outside tools. Event subscriptions arrived as an opt-in beta, so she has to choose to use them, and they were offered on the Pro, Max and Ultra plans.

She first runs `claude --version` to confirm that she has 2.1.349 or later, and checks that her plan is one of those three. The release pointed to https://code.claude.com/docs/en/mcp for details and asked for beta feedback at https://github.com/anthropics/claude-code/issues.